Coding and agentic work on Claude Opus 4.8 or Claude Opus 4.7 should begin one level above the API default. Omitting effort yields `high`, which fits most other intelligence-sensitive workloads, so the higher level must be requested. In Python:

```python
output_config={"effort": "xhigh"}
```

Going lower on Opus 4.8, to `medium` or `low`, needs measurements showing that quality holds. With Opus 4.7, cost-sensitive workloads can use `medium`, and `max` is warranted only if evals reveal measurable headroom at `xhigh`.